Claude Tag identity tokens live 10 minutes. The Claude Tag documentation allows up to 60 seconds of clock skew when checking expiry, but the `anthropics/claude-tag-wif-gateway-sample` gateway grants none, through this setting in `gateway/auth.py`:

```
leeway=0
```

Because the sample tolerates no skew, the gateway's clock must be kept synchronized.